**`usage.cache_creation` and `usage.server_tool_use` on a session thread**

`cache_creation` and `server_tool_use` are nested objects in the `usage` of a session thread returned by Archive Session Thread (Claude API, Managed Agents beta). The first counts tokens used to create prompt cache entries, broken down by cache TTL (time to live). The second reports cumulative server-executed tool usage and is absent until server-tool tracking is available for the thread. An excerpt of the example `usage`:

```json
{
  "cache_creation": {"ephemeral_1h_input_tokens": 0, "ephemeral_5m_input_tokens": 0},
  "server_tool_use": {"web_fetch_requests": 0, "web_search_requests": 3}
}
```